**I've got partial logs by the time I reply. Seems helpful to dump them into the first running result, no?**

Hold them back. With async tools in the Claude API, on models that support the feature, the first running result (the `tool_result` with `"status": "running"` that makes a call async) should be brief. If its content sounds like a final outcome, Claude may conclude that the call is done. Something like "Started job 12. The tests are still running." is enough.

The logs and other output go in late results, which are further `tool_result` blocks that you send afterward for the same call. That first result should also be free of text from sources you don't control.